**Q: Sales emails come in, and I need name, address, plan and whether they want a demo. How would an experienced Claude API user shape that?**

As one object schema, sent in `output_config.format` with `type` set to `json_schema`. That is structured outputs: Claude's response follows the schema you supply. Give each property a type, with strings for `name`, `email` and `plan_interest` and a boolean for `demo_requested`. List all four in `required` and set `additionalProperties` to `false`.

```json
{
  "type": "object",
  "properties": {
    "name": {"type": "string"},
    "email": {"type": "string"},
    "plan_interest": {"type": "string"},
    "demo_requested": {"type": "boolean"}
  },
  "required": ["name", "email", "plan_interest", "demo_requested"],
  "additionalProperties": false
}
```

Given an email saying that John Smith (john@example.com) is interested in the Enterprise plan and wants to schedule a demo, Claude Opus 5.6 (`claude-opus-5-6`) returns JSON such as:

```json
{"name":"John Smith","email":"john@example.com","plan_interest":"Enterprise","demo_requested":true}
```